# Worked example: the media handshake for Zoom RTMS audio and transcripts

The partner-built Zoom plugin in anthropics/knowledge-work-plugins includes an RTMS lifecycle guide whose example asks Zoom's media server for audio and a transcript. RTMS uses a signaling WebSocket and a separate media WebSocket, and this request goes on the media one when it opens:

```javascript
mediaWs.send(JSON.stringify({
  msg_type: 3,
  protocol_version: 1,
  meeting_uuid: idValue,
  rtms_stream_id: streamId,
  signature: signature,
  media_type: 9,
  payload_encryption: false,
  media_params: {
    audio: {
      content_type: 2,
      sample_rate: 1,
      channel: 1,
      codec: 1,
      data_opt: 1,
      send_rate: 20
    },
    transcript: {
      content_type: 5,
      src_language: 9,
      enable_lid: false
    }
  }
}));
```

Type 3 marks the message as the media handshake request. The variable `idValue` contains the meeting UUID, or the `session_id` when the stream comes from Video SDK, and either one travels in `meeting_uuid`. A `media_type` of 9 requests audio together with transcript, and this example leaves payload encryption off.

Most audio values are codes. Content type 2 is RAW_AUDIO, sample rate 1 is 16kHz, channel 1 is mono, codec 1 is L16 (PCM), and `data_opt: 1` selects the mixed stream. A `send_rate` of 20 asks for 20ms chunks. In the transcript block, content type 5 is TEXT, `src_language: 9` is English, and `enable_lid: false` holds that language fixed instead of switching automatically.

Sending the request does not start the stream. The client waits for the media server's success reply and then reports readiness on the other socket:

```javascript
if (msg.msg_type === 4 && msg.status_code === 0) {
  signalingWs.send(JSON.stringify({
    msg_type: 7,
    rtms_stream_id: streamId
  }));
}
```

Type 7 is Client Ready, and it is written to `signalingWs`, not `mediaWs`.